`x-should-retry` answers "whether" and `retry-after` answers "when" for retries in the Anthropic C# SDK. If a Claude API response includes `x-should-retry`, set to `true` or `false`, the SDK obeys it instead of deciding by the HTTP status code. The pause between attempts lasts as long as `retry-after` says. Otherwise the SDK uses a short exponential backoff, a wait that grows from one attempt to the next.